`age -r "$(cat cma-backup.agepub)"` is the encrypting half of the database backup made before upgrading self-hosted Claude Managed Agents. It receives the output of `pg_dump -Fc` through a pipe and encrypts it with the public backup key stored in `cma-backup.agepub`. Encryption is needed because a dump holds all session history in plain text. The Kubernetes and Docker Compose procedures both begin with `set -o pipefail`. On Kubernetes, with the placeholders filled in, the commands are:

```bash
set -o pipefail
PGSSLMODE=require pg_dump -d '<connection-string>' -Fc \
 | age -r "$(cat cma-backup.agepub)" -o cma_server-<old-version>.dump.age
```